"Custom mobile collaboration room" is the first scenario in the Video SDK Flutter guide of the Zoom plugin, a partner-built Claude plugin in Anthropic's `knowledge-work-plugins` repository. In this scenario, teams join named sessions through a branded Flutter UI. The app supports their collaboration with three things: chat, the command channel and share helpers.